`pages/video.tsx` is the page in the Zoom plugin's Next.js Pages Router example that shows the Zoom Video SDK call. The Zoom plugin is a partner-built Claude plugin in Anthropic's knowledge-work-plugins repository. The page loads its video component through `next/dynamic` with `ssr: false`, which prevents server-side rendering (SSR) issues.

```tsx
import dynamic from 'next/dynamic';

const VideoComponent = dynamic(() => import('../components/Video'), {
  ssr: false,
});

export default function VideoPage() {
  return <VideoComponent />;
}
```